A simple hookify rule file consists of YAML frontmatter with five fields and a markdown body. The fields are `name`, `enabled`, `event`, `pattern` (a regex) and `action`, and the body is the message shown to Claude when the rule triggers. The hookify plugin's `/hookify` command gives this template:

```markdown
---
name: {rule-name}
enabled: true
event: {bash|file|stop|prompt|all}
pattern: {regex pattern}
action: {warn|block}
---

{Message to show Claude when rule triggers}
```